**Q: I'm new to this plugin. What do I actually get inside Qodo Skills when I install it?**

The Qodo Skills plugin includes two core skills, named `get-qodo-rules` and `qodo-pr-resolver`. They cover different moments of your work in Claude Code. The first, `get-qodo-rules`, retrieves your team's coding standards from the Qodo API so they can be applied as code is generated, refactored or reviewed. The second, `qodo-pr-resolver`, deals with feedback: it brings in Qodo's review comments from open pull requests and lets you fix the issues they raise. You would reach for `get-qodo-rules` before writing or modifying code, and for `qodo-pr-resolver` when your branch has an open pull request.